**Add > Upload plugin on claude.ai**

**Add > Upload plugin** is the claude.ai menu item that puts a zipped plugin on your own account, which is how an author tests it on claude.ai and in Cowork. A plugin is a folder of skills, MCP connectors, commands and agents with a manifest at `.claude-plugin/plugin.json`. Zip that folder, open your plugins page at https://claude.ai/customize/plugins/yours, choose **Add > Upload plugin**, and pick the zip file. After the upload, the plugin appears on your account, ready for you to check each component.